A developer of a sales-call coaching tool captures requests around a history summary and runs `prefix_diff.py`, a script that compares captured Claude API requests, to see whether the retained turns changed. The harness tucks the summary inside the first retained message, and the script does not check those turns.

Placement explains it. For on-demand compaction (beta `compact-2026-09-04`), the API accepts the signed `compaction` block either as its own `assistant` message or as the first content block of the first kept message. `prefix_diff.py` checks the kept turns only in the first form:

```python
messages = [{"role": "assistant", "content": [compaction_block]}, *kept_turns]
```

With this Python layout, the script compares the kept turns against the earlier request. It lines the two requests up on a kept thinking block that both of them carry.